**Which mode new Claude Code sessions start in from August 14**

On Pro, Max, and Team plans, the mode that a newly opened Claude Code session starts in changes on August 14. From that date, according to Anthropic's announcement in the Claude changelog, new sessions on these three plans run in auto mode. That makes auto mode the default mode of Claude Code for Pro, Max, and Team subscribers, meaning the mode a session begins in when the user has not set another one.